**Calling Activate External Storage with curl on the Claude API**

Activate External Storage is a beta Claude API method that verifies pending External Storage (a bucket in the organization's own cloud account) and makes it available. The curl call is a POST with no body, marked by `Content-Length: 0`, and it passes the API key as a bearer token in the `Authorization` header:

```bash
curl https://api.anthropic.com/v1/organizations/external_storage/$EXTERNAL_STORAGE_ID/activate \
    -X POST \
    -H 'Content-Length: 0' \
    -H 'anthropic-version: 2026-10-21' \
    -H 'anthropic-beta: efs-2026-10-01' \
    -H "Authorization: Bearer $ANTHROPIC_API_KEY"
```

`$EXTERNAL_STORAGE_ID` holds the storage's ID, which starts with `estrg_`.